**How can I tell whether one of our existing Anthropic programs conflicts with EFS?**

Put the list in front of Anthropic. Enterprise Frontier Safeguards (EFS), a beta offering, can't be combined with some Anthropic access programs, so tell your Anthropic account team or Anthropic support (https://support.claude.com/en/articles/9015913-how-to-get-support) which programs your organizations use. Cover all of your organizations in that message, and not only the one you work in day to day. One pairing needs no guesswork: the Cyber Verification Program can be combined with EFS.